A new price introduced while Italian building works are under way can be analysed from sourced elementary prices, taking in spese generali (overheads), utile (profit) and a ribasso (discount) where there is one. A draft agreement report, the verbale di concordamento, goes with that analysis. The Claude marketplace entry for the Plintify plugin places both the analysis and the draft in a skill named nuovi-prezzi.